Jetpost supports handing off work that begins in Claude. A user starts a task there and then passes it either to a teammate or to another AI tool. The plugin's Claude marketplace listing claims that "nothing gets lost" in the transfer, and it backs the claim with the statement "Every note carries the full context." Notes are the items that users send and share through Jetpost's shared inbox.